An MCP contributor wrote one test for her proposal, and a reviewer asked whether one is enough. The thread has gone in circles.

SEP-2484 (created 2026-03-27, Final) settles this for Model Context Protocol Standards Track proposals (SEPs) that change observable behavior with a traceability file, `sep-NNNN.yaml`, kept in the conformance repository. Every normative statement gets a row, and every row is either a check or a documented exclusion. Coverage becomes auditable, and "sufficient" means "the file is complete."

```yaml
sep: 1234
spec_url: https://modelcontextprotocol.io/specification/draft/section#anchor
requirements:
  - check: sep-1234-foo-present
    text: "MUST include `foo` in the response"
  - text: "MUST be rendered in a monospace font"
    excluded: "Client rendering; not observable at the protocol level"
```

She should list each MUST, MUST NOT, SHOULD and SHOULD NOT from her Specification section, along with equivalents such as SHALL, REQUIRED and RECOMMENDED. MAY requirements need no row.